"The changes look correct to me" is not a sign-off that Olu accepts from anyone on his mobile game team, and he does not want it from Claude Code either. He needs a definition of finished that rests on something observed.

A verification skill in Claude Code supplies one. A skill is a folder with a `SKILL.md` file describing a procedure, and a verification skill's procedure is a set of gates, the checks that a change has to pass, such as the test suite and the check for weakened tests. For this skill, "done" does not mean that the code looks right from reading the diff alone. It means that the gates were run, their outcomes were observed, and the results were stated explicitly. Olu writes his `SKILL.md` so that it ends with a pass or fail report with evidence attached.